To collect market expectations and outside context for a company's upcoming earnings report, Claude is instructed to run five Kensho Grounding `search` queries: one each for earnings estimates, analyst ratings, risks, recent news and sector outlook. None of the five may be left out. This step is Phase 4, "News, Estimates & Sector Intelligence", of `earnings-preview-single`, a skill in S&P Global's partner-built plugin, which is published in the anthropics/financial-services repository on GitHub.